**Answering repeated questions about the same documents for less**

When many questions target one collection of documents, a one-time distillation step can bring the cost of answering down to a fraction. The approach condenses the corpus into a wiki a single time and draws later answers from that wiki. Anthropic demonstrates it with Claude Managed Agents, a beta feature of Claude Platform, in the knowledge wiki quickstart, which is located at `managed-agents/knowledge-wiki` in `anthropics/claude-quickstarts` on GitHub.